The `recruiting-pipeline` skill in Anthropic's HR plugin (repository anthropics/knowledge-work-plugins) ends with a conditional instruction headed "If ATS Connected." An ATS is an applicant tracking system. When one is connected, the skill tells Claude to do three things: pull candidate data automatically, update statuses, and track pipeline metrics in real time. The instruction applies only under that condition.